Who takes part in a trial is handled under five headings: inclusion criteria, exclusion criteria, lifestyle considerations, screen failures, and strategies for recruitment and retention. These make up Section 5, Study Population. How the trial is set up is handled just before, under four headings: overall design, scientific rationale for study design, justification for dose, and end of study definition, which form Section 4, Study Design. Both groupings come from the table of contents that Anthropic's clinical-trial-protocol skill (anthropics/healthcare on GitHub) tells Claude to follow exactly.